# Runbook: scheduled structured outputs jobs on Claude Mythos 5.2

This runbook covers batch scripts that call the Claude API with `claude-mythos-5-2` and a JSON schema. The behavior is shared by Claude Mythos Preview and all models numbered 5.5 or lower.

**Background.** The API compiles a schema into a grammar before it can use it, and it stores the result automatically. A compiled grammar stays cached for 24 hours counted from its last use, and requests that reuse the schema in that window run much faster.

**Expected latency by job**

| Job | Grammar state at start | What to expect |
| --- | --- | --- |
| Hourly job, unchanged schema | Last used an hour ago, still cached | Much faster requests |
| Weekly job, schema used nowhere else | Past the 24-hour window | No cached grammar to count on |
| First run of a brand-new schema | Never compiled | Added latency on the first request |
| Job with tool use whose tool set changed | Cache invalidated | No benefit from the old grammar |

**Before deploying a tool change.** Check whether the job combines structured outputs with tool use. If it does, adding or removing a tool invalidates the grammar cache even when the output schema is untouched.

**When consulting Anthropic's schema rules during an incident.** The Schema compilation section of Structured outputs schema rules was written for models later than Claude 5.5, as was the order of properties under Property ordering. Neither explains Claude Mythos 5.2. One item carries over: the 429 error applies to all models, so these jobs should be ready for it.